**Worked Example: From a Transaction Hash to the ERP with the TRES Finance Plugin**

Suppose an accountant has the hash of an on-chain payment that settles a vendor bill. The company keeps its crypto ledger in TRES Finance and has NetSuite connected as its ERP (enterprise resource planning system). The TRES Finance plugin for Claude Code has a skill for each part of the job.

The accountant starts by understanding the transaction. Given the hash, `tres-tx-story` returns an animated SVG flow diagram of all the asset movements together with a plain-language account of what took place.

Next the payment needs a place in the ledger. `tres-explorer-tx-to-ledger` accepts the same hash, or a blockchain explorer URL, and converts the on-chain data into a structured TRES Finance ledger entry.

With the entry recorded, `tres-invoice-bill-matching` links it to the open bill. The skill works for both AP and AR (accounts payable and receivable), so an incoming payment could be matched to an open invoice in the same way. It picks the payment account from the chart of accounts (COA), can optionally align fiat values, and syncs the transaction to the connected ERP. NetSuite is one of three supported systems, along with Xero and QuickBooks Online.

If the company also needs ERP accounting rules, `tres-erp-rule-suggestions` guides that work. It retrieves wallets, the chart of accounts, existing rules and transaction profiles over the TRES MCP (Model Context Protocol) connection, proposes inventory, behavioral and fee/gain-loss layers matched to the cost basis mode, and calls `upsertRule` only after the proposal is approved.